The bill for AI services at a software startup has climbed three months in a row, and Mateo, the finance manager, has been asked to find out why and where savings might be. Engineering is evaluating the MuleSoft plugin for Claude, so he checks whether it has anything for spending.

The MuleSoft listing in the Claude marketplace shows four cost tools for the MuleSoft MCP (Model Context Protocol) server:

```
fetch_cost_overview
fetch_cost_instances
fetch_cost_instance_timeseries
fetch_cost_optimization_recommendations
```

All four start with `fetch_cost_`. Their names refer to an overview, instances, an instance time series and optimization recommendations, and the last of these is the name nearest to Mateo's question about savings. The listing supplies no parameters for them. It does say that the server's Monitor feature tracks cost, along with traffic and performance, across every service.